**For an admin dashboard showing each plugin's current description and scan result, do I have to hit the versions endpoint once per plugin?**

You don't. In the Claude Enterprise Plugins API, `GET /v1/organizations/plugins` (scope `read:plugins`) returns plugin objects whose `display_name`, `description`, `manifest_version`, `components`, `content_scan`, and `reach` describe the served version, meaning the version members receive. `reach` reads `contained`, `privileged`, `remote`, or `null`. Page through the list until `next_page` is `null` and you have the whole dashboard.

Each object also carries two IDs prefixed `pluginver_`: `served_version_id` for the version members get and `latest_version_id` for the newest one. When they differ, those six fields say nothing about the newer version, and you need the plugin's version list to inspect it.